Stop reasons belong to the core patterns of the Claude Messages API, the API that the Claude Platform quickstart calls through SDK methods such as `client.messages().create(params)` in Java. System prompts and multi-turn conversations are named alongside them, and the set includes other patterns as well. A developer learns stop reasons in the guide "Using the Messages API", which Claude Platform recommends reading after a first successful API call.